**`max_content_bytes` under `metadata_only`**

`max_content_bytes`, the cap on bytes of content in one exported span, depends on `content_mode`, the setting for what spans contain. Both are in the `traces` block of the Anthropic Terraform provider's `anthropic_telemetry_destinations` data source. A destination whose `content_mode` is `metadata_only` keeps its `max_content_bytes` value. The limit applies once `content_mode` is `content`.

```
content_mode = "metadata_only"   # max_content_bytes is kept
content_mode = "content"         # max_content_bytes applies
```